A museum's exhibit-research agent began as a Python prototype, and the team is now choosing a language for production. One line needs porting: the call that lifts a session's spending cap, written `budget=None` in Python.

That cap is a session budget on Claude Managed Agents (beta), and a session update that passes a null budget removes it. Each SDK spells the null differently:

| Language | Form |
|---|---|
| TypeScript | `budget: null` |
| Java | `.budget(Optional.empty())` |
| C# | `Budget = null` |
| Go | `Budget: param.NullStruct[anthropic.BetaManagedAgentsBudgetLimitParam]()` |
| Rust | `.budget(Nullable::Null)` |
| Ruby | `budget: nil` |
| PHP | `requestOptions: ['extraBodyParams' => ['budget' => null]]` |
| CLI | `--budget null` |

PHP sends the value through `extraBodyParams`, and Go uses `param.NullStruct`. Whichever form the team picks, removal is permanent for that session, which can't receive a new budget afterward. To keep a cap in place, the update should change `max_list_cost`.